The `egress.gateway.internalCIDRs` list needs two kinds of attention when a Kubernetes deployment of self-hosted Claude Managed Agents moves from 0.17.0 or earlier to 0.20.0. First, delete every IPv6 entry, because the chart refuses them. Second, confirm that the egress gateway can reach three destinations without relying on that list: the Kubernetes API, DNS, and your server. This applies only to deployments that have the setting.